**Don't tear down an Azure setup that passed**

A company sells a meeting-notes product in which its own customers use Claude. Its developer connected an Azure subscription to Anthropic, saw the access check pass, and then found that no link had been made. His instinct is to remove the Azure permissions and repeat the whole process.

Both parts of that plan are wrong for him. When the Verification Portal, where cloud accounts are linked, verifies an Azure subscription but doesn't link it, the setup in Azure should stay as it is, because access was verified.

He also shouldn't link again, since his customers use Claude through his product. He should contact his account team. An organization whose customers don't use Claude through its product follows the specific message that the portal shows, and some of those messages do call for linking again.